Running Claude Haiku 4.5 on AWS starts with knowing which of three routes the application takes, since the identifier depends on the route. A string that begins with `global.` and ends with `-v1:0`, namely `global.anthropic.claude-haiku-4-5-20251001-v1:0`, belongs to Amazon Bedrock (bedrock-runtime). The shorter `anthropic.claude-haiku-4-5` is the ID for Amazon Bedrock. The bare form `claude-haiku-4-5`, spelled the same as the Claude API alias, identifies the model on Claude Platform on AWS.